**Q: I'm sketching our worker deployment for Claude Managed Agents, and I've penciled in a storage bucket as the permanent home for skills and agent memory. Self-hosting the sandbox makes that my job, doesn't it?**

No, you can drop the bucket. With self-hosted sandboxes (in beta), Anthropic remains the one that stores skills and memory stores. Your environment worker, the process on your infrastructure that serves the `self_hosted` environment's queue, downloads the agent's skills and the session's memory stores when it claims a session. What your sandbox holds is a copy for that session.

One platform caveat applies: if the worker host is a Mac, it has to be prepared first before memory stores can be used there.